**Our self-hosted Claude Managed Agents server rejects every new `wag` vault credential. What did we miss?**

Most likely `agent_identity.wag.authorization_servers` is absent from your settings file. That setting lists the OAuth authorization servers that your server asks for an agent's access token when it uses workload authorization grants, the feature behind the `wag` credential type. When it is missing, the server accepts no new vault credential of type `wag`, and calls made under one that is already stored fail.

The setting is file-only, so add it to the server's YAML settings file and restart your servers. Check two other prerequisites too: grants need the agent identity settings, and they need entries in `mcp.allowed_hostnames`, the list of MCP server hostnames that your server can connect to.